A biotech team's knowledge archive exports everything for a Claude Enterprise project, then compares the result with the project's chat count as a completeness check. The numbers look reasonable, but a researcher can't find a session that one of the project's sessions launched on her behalf.

Both measures share a gap. On the Compliance API's remote session list, `GET /v1/compliance/apps/sessions/remote`, the `project_ids[]` filter lists sessions for projects in the new projects experience. Apart from threads on a user's machine, it does not return sessions that one of the project's sessions starts for a user. The project's `chats_count` field does not count them either.

Comparing the filtered list with `chats_count` therefore can't reveal these missing sessions. The developer should stop treating that comparison as proof of completeness, and the archive's description should say that sessions started this way fall outside the per-project export.